**Q: How many tools does the Era Context plugin for Claude have, and how are they organized?**

Era Context, a personal finance plugin in the Claude marketplace, lists 24 tools. Each tool name starts with a prefix, followed by a double underscore and then the action, as in `insights__get_cash_flow`. The prefixes sort the tools into six groups:

- `accounts`: 2 tools
- `billing`: 3 tools
- `connections`: 1 tool
- `insights`: 5 tools
- `knowledge`: 8 tools
- `transactions`: 5 tools

The knowledge group is the largest, and the connections group is the smallest, holding only `connections__connect_bank_account`.